On Team and Enterprise plans, members connect to a Claude plugin's MCP server with their own account after an Owner has added the connector for the organization. Sign-in goes through the OAuth flow of the server itself. On claude.ai and in Cowork, the place to add or connect a server defined in the plugin's `.mcp.json` is the plugin's **Connectors** tab, where the entry is listed.